The bookkeeper at a translation agency wants a cost per document. The developer's spreadsheet assumes one request per job, but long contracts translated with `claude-sonnet-5-6` now pause and continue over several requests.

That continuation comes from Resumable Messages, a Claude Platform beta (header `resumption-2026-10-08`) in which a paused response can return a token for resuming the turn. One turn can therefore span several requests, and the feature has its own pricing rules that define how those requests are billed. The estimate should be built on those rules.

Counting streamed text is a weak substitute, because the resuming stream sends the incomplete block again from its start and marks already returned output with `"replayed": true`. The paused stream reports usage, such as `"output_tokens": 32768`, in `message_delta`.

On Amazon Bedrock, the beta excludes AWS GovCloud, and bedrock-runtime supports it through InvokeModel only, not Converse.